**To resume after `pause_turn`, do I just fire off the user's original question again?**

That leaves out the important part. On the Claude API, `stop_reason: "pause_turn"` means the server-side tool loop (the one Anthropic runs for tools such as `web_search` and `web_fetch`) reached its iteration limit while Claude was still working. To resume, re-send the conversation with the paused response included in it.

So your next request holds the messages you sent before plus the assistant response that came back paused. That response is what lets Claude continue from where it left off. You don't add `tool_result` blocks for the server tools, since those are never constructed by your application.